**The `messages` parameter (Claude API, count_tokens)**

`messages` carries the input messages for `POST /v1/messages/count_tokens`, the Claude API endpoint that counts tokens without creating a Message. Every entry must be an object that has both a `role` and a `content`. The array may hold just one message with the `user` role, or several `user` and `assistant` messages. One request can contain at most 100,000 messages. The simplest form is:

```json
[{"role": "user", "content": "Hello, Claude"}]
```